# Worked example: three obstacles while connecting one laptop to Claude for Government

An administrator installs Claude Desktop on a test laptop and enters the bootstrap address, which tells the app where to reach Claude for Government, in the app's configuration window.

**A reset connection.** After she chooses **Sign in with your organization**, Chrome shows `ERR_CONNECTION_RESET` instead of the sign-in page. Some web filter, firewall, or proxy reset the connection, on the agency's network or on the Claude for Government side. Had a second browser opened the address, she would have checked Chrome's proxy and DNS settings. Firefox also fails, with "Secure Connection Failed" and `PR_CONNECT_RESET_ERROR`, so she tests from outside the agency's network using a phone on cellular data. A web page loads, and she asks the network team to allow the host in that address plus the required network-access hosts. If the phone had failed too, or the team had found no block, the next contact would be the Anthropic representative, supplied with the address, the error's time and time zone, and the network's public IP addresses.

**An expired code.** With the block lifted, she begins sign-in and steps away for ten minutes. The browser then says the code expired, because Claude Desktop stops waiting after about five minutes. Starting sign-in again issues a fresh code.

**An approval window.** Once she is signed in, **Apply settings from your organization?** appears. She dismisses it and the app quits. The window appears after sign-in or at every launch when the address was entered in the app or set per user (for example under `HKEY_CURRENT_USER`) and **Allow** hasn't been clicked. The address shown is on the agency's host, so she clicks **Allow**. Had it not been, she would have checked the device's bootstrap address.